**I want every new Claude Code session to start on a particular model, but I still want my `/model` choice to stick. Isn't `ANTHROPIC_MODEL` the variable for that?**

Not for that combination. Claude Code 2.1.236 added a separate environment variable, `ANTHROPIC_DEFAULT_MODEL`, which fits what you describe. It sets the model that new sessions start on. If you later pick a model with the `/model` command, that pick overrides the variable and persists across restarts. The changelog points to this as the difference from `ANTHROPIC_MODEL`, which does not behave that way. Use `ANTHROPIC_DEFAULT_MODEL` when you want a starting model that a `/model` pick can replace and keep replaced.